A backend engineer named Tobias keeps a hand-written JSON file that describes what his Rust MCP (Model Context Protocol) tool returns, including a sentence for each field. It drifts out of date whenever he edits the struct.

With the `rmcp` crate he can derive that description from the code. When a tool's output type derives `JsonSchema`, the server is able to advertise its shape as the tool's output schema, the JSON Schema that tells clients what the structured result looks like. The `///` doc comments on the fields turn into property descriptions in that schema.

```rust
#[derive(Debug, Serialize, JsonSchema)]
pub struct Forecast {
    /// Latitude the forecast is for.
    latitude: f32,
    /// Longitude the forecast is for.
    longitude: f32,
    /// The forecast periods, soonest first.
    periods: Vec<Period>,
}
```

Here "Latitude the forecast is for." becomes the description of `latitude`. The nested `Period` type derives `JsonSchema` as well.